**What was Skillfully planning to do next with Claude?**

Anthropic's case study on Skillfully, the recruiting company behind Claude-powered job simulations, described a roadmap with two items. One was expanding Claude's role in giving job seekers personalized feedback and coaching, so candidates could understand their strengths and potential growth areas. The other was using Claude to power new automations that help employers deliver a brand-positive candidate experience at a global scale. These were stated plans at the time of the case study, not shipped features. CEO Brett Waikart described the aim as creating rich, dynamic interactions rather than "reducing candidates to checkboxes on a resume."